**Q: I'm new to the Claude Agent SDK. I'd like my agent to find out what the user wants before it goes off and does things. Is there a setting that encourages that?**

Try `permissionMode: "plan"`. In the Claude Agent SDK, this option nudges Claude toward asking before acting. It places Claude in a requirements-gathering frame, where asking clarifying questions comes naturally. In TypeScript it goes among the options passed to `query()`:

```ts
permissionMode: "plan",
```

The AskUserQuestion HTML previews demo in the anthropics/claude-agent-sdk-demos repository relies on it for its branding assistant. There it is paired with `tools: ["AskUserQuestion"]`, which makes `AskUserQuestion`, the tool Claude uses for clarifying questions, the only tool on offer.